Public, aggregate and de-identified are the three properties that one Claude marketplace listing claims for the whole of its data. That data concerns US states and counties and includes measures such as overdose trends, measles activity and obesity prevalence. The listing making this statement is the one for PopHIVE, a plugin that supplies surveillance data from the Yale School of Public Health.